It is release night, and Imani, a web developer, is tired of asking Claude Code the same question every few minutes about whether the rollout has finished. She wants the question to repeat by itself, and she wants a way to halt scheduled repeats at once if needed.

Claude Code 2.1.71 added the `/loop` command, which runs a prompt or a slash command on a recurring interval:

```
/loop 5m check the deploy
```

Here `5m` is the interval and the rest is the prompt. The same release added cron scheduling tools for recurring prompts within a session.

The stop switch came in the following release. Claude Code 2.1.72 added the `CLAUDE_CODE_DISABLE_CRON` environment variable, which immediately stops scheduled cron jobs mid-session.